**Summarize compared with `/branch` in Claude Code**

Summarize, available in the Claude Code rewind menu (`/rewind`), compresses context while you remain in the same session. It works like a targeted `/compact`. It is not the tool for branching off. For trying a different approach while the original session is preserved intact, use `/branch` or this command:

```bash
claude --continue --fork-session
```